`supplier-quote-request` is the Claude for Manufacturing skill that builds supplier RFQ packages, and one of its triggers is a supplier-caused flag, an inbound record attributing a quality problem to a supplier. If the flag arrives with `confidence: low`, the skill still proceeds. It runs as an exploratory alternate-source search and labels the work as exactly that, not as a response to an established supplier failure.